Opening the x86 entry of Windows PowerShell is the thing to avoid with Claude Code: choosing Windows PowerShell itself clears the error `Claude Code does not support 32-bit Windows`. A shell is also mandatory on Windows, either PowerShell or the bash that Git for Windows supplies. Install one of them when you see `Claude Code on Windows requires either Git for Windows (for bash) or PowerShell`.